**Disabled by default: MCP extensions under SEP-3392**

SEP-3392 (Extension Lifecycle, created 2026-09-25) keeps Model Context Protocol (MCP) extensions disabled by default at every lifecycle stage. The rule covers Experimental, Beta and Stable extensions alike, so an implementer has to opt in deliberately before using one. SEP-3392 lists this as a security control, since Experimental and Beta extensions iterate without Core Maintainer review and may contain an insecure design.